The `budget_tokens` value in extended thinking, the deprecated fixed-budget mode of the Claude Messages API, is best chosen by task and then refined. Complex tasks start at 16,000 tokens or more, while short ones start near the 1,024 minimum. Results guide the adjustments from there. A bigger budget lets a model such as Claude Opus 4.5 reason more, but each increase pays back less and adds latency.